A sign-in restriction configured in the claude.ai admin console can lose to a value on the device. Console settings reach Claude Code as remote settings, and on any machine carrying an MDM policy or a `managed-settings.json` file, the on-machine value is used when both define the same sign-in key. The right place for these values is therefore the policy or file itself. The exception covers the login keys, `forceLoginOrgUUID` among them.